**What stops a hostile site from reading the token**

Yuki is reviewing developer tooling and spots a worry. The MCP Inspector web client injects its per-launch session token into `index.html` on every page load. She asks whether a malicious website could point its own domain at `127.0.0.1`, load that page, and read the token.

That attack is DNS rebinding, and the Inspector's `Host` header allow-list is what stops it. The origin allow-list cannot do so, because a same-origin `GET /` carries no `Origin` header and that list never sees the request. The `Host` check runs ahead of every route, including `GET /`, and answers `403` to a hostname that it does not allow.

Yuki therefore checks that `MCP_INSPECTOR_ALLOWED_HOSTS` and `ALLOWED_ORIGINS` hold only intended names, since hostnames from both pass the `Host` check.